Searching the Python client for a top-level place to keep an agent's logins turns up nothing for the developer of a conference-room booking assistant, who needs to store access to an outside calendar service.

In Claude Managed Agents (beta), credentials are nested under vaults, so the path in Python and TypeScript is `client.beta.vaults.credentials`. The Go SDK uses `client.Beta.Vaults.Credentials`.

```python
client.beta.vaults.create(...)
client.beta.vaults.credentials.create(...)
client.beta.vaults.credentials.mcp_oauth_validate(...)
```

Vaults and credentials share six methods: `create`, `retrieve`, `update`, `list`, `delete` and `archive`. Credentials add a seventh that vaults lack, `mcp_oauth_validate`, written `McpOauthValidate` in Go, where `create` and `retrieve` also become `New` and `Get`. The SDK attaches `anthropic-beta: managed-agents-2026-04-01` to vault calls automatically, so the booking assistant's code sets no beta header itself.